**Socket.IO path for a Zoom RTMS app behind an nginx prefix: how do I set it?**

Make it match the nginx config. The RTMS (Zoom Realtime Media Streams) quickstart in the Zoom plugin of Anthropic's knowledge-work-plugins repository chooses the path by inspecting the page URL:

```javascript
const socketPath = window.location.pathname.includes('/my-app') 
    ? '/my-app/rtms-socket' 
    : '/rtms-socket';
const socket = io({ path: socketPath });
```

When the browser's pathname contains `/my-app`, the client connects on `/my-app/rtms-socket`; otherwise it uses plain `/rtms-socket`. The chosen value goes to `io()` as the `path` option. Here `/my-app` stands in for whatever prefix your nginx deployment uses, so replace it in both places with your real prefix and keep it in line with the nginx location.